`revision_mismatch` is the mark that Claude for Manufacturing puts on a routing (the operation list for one part revision) whose revision differs from the one being quoted or current. The routing stays on the `routings` tab, and the `quote-build` skill shows it as superseded and never prices from it. A routing with no revision at all is neither a mismatch nor a match: it is reported as revision-unknown and never assumed current, and `quote-build` may use it only with that label on every line it touches.